A bioinformatician named Priya wraps a sequence-alignment pipeline in an MCP (Model Context Protocol) server for Claude Code. Jobs take up to 30 minutes, and her cluster keeps the output for an hour afterward. She has to report how long a job remains available, and she is about to send just the one hour.

That would undercount. In an MCP task, the handle that Claude Code polls for slow work, the `ttlMs` field states in milliseconds how long the server keeps the task, and the clock starts at the task's creation rather than at its completion. The right value is the longest run time plus the time the result is retained. For Priya, 30 minutes plus one hour gives:

```json
{ "ttlMs": 5400000 }
```

If her server kept tasks with no time limit, she would send `"ttlMs": null` instead.